**`HookCallback`**

`HookCallback` is the function type for a hook callback in the TypeScript Agent SDK. It takes three arguments. `input` is a `HookInput`, the union of all hook input types. `toolUseID` is a string or `undefined`. `options` is an object holding `signal`, an `AbortSignal`. The function returns a promise that resolves to a `HookJSONOutput`.

```typescript
type HookCallback = (
  input: HookInput,
  toolUseID: string | undefined,
  options: { signal: AbortSignal }
) => Promise<HookJSONOutput>;
```